An expired token or the wrong OAuth scopes are the two causes to check when the Zoom REST API answers "401 Unauthorized". A "429 Too Many Requests" answer calls for a different step: read the response headers to find the reset time. The first error leads to the Authentication Flows document and the second to the Rate Limiting Strategy document. Both diagnoses come from the Zoom plugin's `build-zoom-rest-api-app` skill in the `anthropics/knowledge-work-plugins` repository.